"Install as app," announced in beta by Anthropic on November 24, 2026, changes how a Claude artifact (an output such as a webpage or tracker built with Claude) appears on a computer. Once installed as a Mac or Windows app, the artifact has its own icon and opens in its own window instead of inside Claude. The app can be shared with others. It needs the user's permission before it can interact with the computer, and the user chooses how much to allow.